The AEO & AI Overview Optimizer plugin from Automations.app, found in the Claude plugin marketplace, spreads its 16 Agent Skills across a stated list of topics. According to the listing, they cover diagnosing visibility, answer-first content, original proof, attribution, inclusion and preview controls, Search Console AI reporting, query groups, analytics and editorial experiments, all in the context of AEO and Google AI Overviews.